**Can someone show a basic "hello" Messages request for Claude in Java, with imports? I keep guessing the package wrong.**

With the Anthropic Java SDK, both classes that you need, `MessageCreateParams` and `Model`, live in `com.anthropic.models.messages`:

```java
import com.anthropic.models.messages.MessageCreateParams;
import com.anthropic.models.messages.Model;

MessageCreateParams params = MessageCreateParams.builder()
    .maxTokens(1024L)
    .addUserMessage("Hello, Claude")
    .model(Model.CLAUDE_OPUS_5_6)
    .build();
```

`MessageCreateParams.builder()` starts the request. `maxTokens(1024L)` sets the token limit as a `long` literal, `addUserMessage("Hello, Claude")` adds the user's text, and `model(Model.CLAUDE_OPUS_5_6)` selects the model through a constant. `build()` then produces the finished, immutable params object. Building doesn't send anything. To send the request, pass the object to `client.messages().create(params)`, where `client` is an `AnthropicClient`, and you receive a `Message`.